`{"type": "ephemeral"}` is the value given to `cache_control` in Claude prompt caching, and `ephemeral` is the sole supported cache type. An entry lives for 5 minutes unless the 1-hour duration is set. This Python call to the Messages API uses automatic caching with the default lifetime, where `long_system_prompt` must be long enough for the prompt to reach the model's 512-token minimum:

```python
client = anthropic.Anthropic()

response = client.messages.create(
    model="claude-opus-5-6",
    max_tokens=1024,
    cache_control={"type": "ephemeral"},
    system=long_system_prompt,
    messages=[{"role": "user", "content": "List the main characters."}],
)
```